**`user.tool_confirmation` and blocked messages in Claude Managed Agents**

`user.tool_confirmation` releases more than a single tool call. In a Claude Managed Agents session that is not using async tools, a call paused for this event also blocks new messages to the session. The pause begins with a tool-use event whose `evaluated_permission` is `ask` and has no time limit, so the block lasts for as long as the confirmation goes unsent. The blocking of messages applies specifically to the case without async tools.